`next_action_poll_backoff_ms` is a field in the status response of Westlaw Deep Research, and it holds a duration in milliseconds. The `cocounsel-legal:deep-research` skill in the CoCounsel Legal plugin tells Claude to use it while the research is neither complete nor failed: sleep for that duration, then poll again with this call.

```
legal_research_check_deep_research_status(conversation_id)
```

One adjustment applies. If `percent_complete`, the progress value, has not changed across two consecutive checks, Claude is to add 5 seconds to the sleep.